`created_by` is a read-only attribute of `anthropic_beta_bedrock_memory_store` in the Anthropic Terraform provider. It records the caller that created the Amazon Bedrock memory store and is null when no creator was recorded. Four nested actor types are defined:

- `iam_user_actor`, with `arn` and `iam_user_id`
- `person_actor`, with `issuer` (the person's identity provider) and `subject` (the person's subject at that provider)
- `role_actor`, with `arn` and `role_id`
- `root_user_actor`, with `arn`